A user who moves from third-party (3P) mode to standard Claude Desktop and later returns finds that Claude Desktop on 3P picks up the same connector credentials as before. Nothing was revoked by the switch, and standard Claude Desktop, the claude.ai sign-in mode, didn't use them in the meantime. This behavior covers connector sign-ins made outside **Code**, on devices configured through MDM, a local file, or a bootstrap server where the migration to Claude Enterprise is off.